To create a document there is `documents_create_document`, and to read one there is `documents_get_document`. Changing a document is covered by `documents_edit_document` and `documents_replace_document_content`, searching by `documents_search_product_documents`, and `documents_get_document_guide` rounds out the set. These six document tools are part of the Productboard connector, which lets Claude work directly with data in the Productboard product management platform.